**Why won't `await foreach` compile on `client.Models.List()`?**

*Listing Claude models in C#. I assumed the call returns a stream I can loop over with `await foreach (var m in client.Models.List())`, but the compiler rejects it.*

In the Anthropic C# SDK, `client.Models.List()` returns a `Task<ModelListPage>`, a task that resolves to a page of models. That task is not directly async-enumerable, so `await foreach` cannot consume it. Split the work in two: await the task to get the page, then loop over the page's `Items` with an ordinary `foreach`.

```csharp
using System;
using Anthropic;

AnthropicClient client = new();

var page = await client.Models.List();
foreach (var m in page.Items)
{
    Console.WriteLine(m);
}
```

This loop covers the single page held in `Items`. If you need every page, run `await foreach` over `page.Paginate()` instead.